An engineer reviewing a Managed Agents agent on Claude Platform notices that a custom skill is attached at a specific version number and wants to retrieve just that version. The Skills API addresses a version beneath its skill, so the path names the skill first and the version last. Sending `GET` to `/v1/skills/{id}/versions/{version}` with both values filled in performs the Get Version operation.